Someone who wants to send and receive SMS, retrieve the transcript or recording of a call, or manage the contacts and deals in a CRM while working in Claude can find a plugin for those jobs on the Claude marketplace. That plugin is Allo. According to its page, claude.com/marketplace/plugins/allo, all of these tasks are carried out directly from Claude.